The Activity Feed and a Security posture attestation in claude.ai follow different deletion rules. An attestation records an organization's standing on a security control, and the feed can contain a separate record of who made it. That record never includes the comment, meaning the written answer saved with the attestation. It is not deleted when the attestation is cleared or replaced, when the person's account is deleted, or when the organization is deleted.